Which returned reasoning shows up on the bill? Say a request to Claude Opus 5.5 carries some of its own earlier thinking blocks plus a few written by Claude Fable 5.1, which Claude Opus 5.5 can't read. The usable Opus 5.5 blocks stay in context and count as input. The Fable 5.1 blocks are dropped by the Claude API at no charge, as are blocks the current account can't use. The feature making this distinction is preserved thinking.